A scheduling-software analyst must map her product's visit data to FHIR: how far along a visit is, and whether it was a clinic appointment, an admission, an emergency visit or a video call. Both belong on the Encounter resource, and the fhir-developer-skill in Anthropic's anthropics/healthcare repository lists the values.

Encounter.status takes:

`planned | arrived | triaged | in-progress | onleave | finished | cancelled | entered-in-error | unknown`

For Encounter.class, the skill gives four common codes. `AMB` (ambulatory) is for outpatient visits, `IMP` (inpatient encounter) for hospital admissions, `EMER` (emergency) for the emergency department, and `VR` (virtual) for telehealth.

A video call that has ended would map to status `finished` and class `VR`. She should note that `onleave` has no hyphen while `in-progress` does. Both `status` and `class` are required on an Encounter in FHIR R4, so every mapped visit needs the two of them.